Dictation is a feature of Claude for M365, the group of Claude-powered add-ins that work inside Microsoft's Excel, PowerPoint, Word, and Outlook. It lets a user speak a prompt instead of typing it. A prompt here is the request given to Claude, such as a question about the open file or email or an instruction to edit its content.